**What's the difference between an enrollment URL and an action URL for user profiles in the Claude API beta? They sound nearly the same.**

Both create a link for the end customer behind a user profile, which is the record that registers that customer. Create Enrollment URL makes a link that sends the customer to the Verification Portal from Claude Platform on AWS. Create Action URL makes a link that sends the customer to the Verification Portal, and its description doesn't mention Claude Platform on AWS.

Each is a POST under the profile's path. Note that one path segment is singular and the other plural:

```
POST /v1/user_profiles/{user_profile_id}/enrollment_url
POST /v1/user_profiles/{user_profile_id}/action_urls
```